No report endpoint and no bank-transaction feed: those two limits mean one ledger connector cannot supply a full monthly close alone. It provides the register and the uncategorised count, while the owner exports the Profit and Loss report and hands over a bank statement. Without the connection, an Account Transactions export is needed as well. The ledger is Zoho Books, and this handling is written into month-end-prep, a skill in Anthropic's Small Business plugin.